Listing `private_key_jwt` in `token_endpoint_auth_methods_supported` affects which client ID Claude presents to an authorization server that relies on Claude's Client ID Metadata Document. In Enterprise Managed Auth token requests (Claude Team and Enterprise plans), Claude then authenticates with a signed client assertion. The keys for verifying it are at the `jwks_uri` given in the `confidential_client` document. The public document's URL should remain accepted, alongside the ID that Claude uses in this case: `https://claude.ai/oauth/mcp-oauth-client-metadata/confidential_client`.